**Is the work piling up, or is it moving?**

Priya runs a small platform team whose own machines take jobs from a Claude environment. When someone complains that nothing is happening, she logs into each machine and reads logs to guess whether jobs are stuck in line. She wants one call that summarizes the line itself.

The Claude API has such a call: Get Queue Statistics, `GET /v1/environments/{environment_id}/work/stats`. It returns statistics about the work queue for a single environment, identified by its ID in the path. The endpoint is in beta, and requests to it in Anthropic's examples carry the header `anthropic-beta: managed-agents-2026-04-01`.

```bash
curl https://api.anthropic.com/v1/environments/$ENVIRONMENT_ID/work/stats \
    -H 'anthropic-version: 2026-10-21' \
    -H 'anthropic-beta: managed-agents-2026-04-01' \
    -H "Authorization: Bearer $ANTHROPIC_API_KEY"
```

With that request in a script, Priya can check the queue first and open machine logs afterward.